**Reference: reading the signals of preserved-thinking enforcement**

The preserved-thinking check verifies that a replayed `thinking` block still matches the conversation that produced it. Enforcement means that the API acts on a mismatch, by default with a 400.

**Settled by the model.** Every account is enforced on Claude Fable 5.2, Claude Mythos 5.2 and the 5.6 models, none of which has a record-only mode. Enforcement is the default on Claude Mythos 5.1.

**Visible in production.** Either some requests return 400s from the check, or a request that carried only the `thinking-binding-controls-2026-08-01` beta header succeeds and reports a `thinking_mismatch_allowed` entry for each block that failed.

**Found by a probe request.** It goes to the model that the code targets and needs four things: that model's own history, an edit with a thinking block after it, the beta header, and no `prefix_mismatch_behavior` field.

| Result | Meaning |
|---|---|
| 400, while the unedited history passes | The request got the error |
| `thinking_mismatch_allowed` entries | The request got no error |
| Empty array | Nothing is proven |
| 200 from the Message Batches API | Returned either way |

**Proven by the self-test.** The drop-block probe script exercises the enforced path with three billed requests, one that mints a thinking block and two that replay it. It works against the first-party API only, and captures from Amazon Bedrock or Vertex AI can't be replayed with it.

```text
python3 shared/preserved-thinking-migration/drop_block_probe.py --self-test --model <the target model id> --yes --mode error
```

With `--mode error`, the edited replay should return the 400. Run the self-test with a test key, and never point it at production traffic.